**Copied my model string from a Microsoft Foundry deployment into a Google Cloud one and Claude Opus 4.7 accepted it. Lucky, or can I reuse it everywhere?**

It wasn't luck, but the string doesn't carry over everywhere. Claude Opus 4.7 is offered on seven platforms, and five of them share the ID `claude-opus-4-7`:

- Claude API
- Claude Platform on AWS
- Microsoft Foundry
- Claude Models on Google Cloud (Google managed)
- Claude Models on Google Cloud (Anthropic managed)

The remaining two are the Amazon Bedrock platforms, and each has its own ID. On Amazon Bedrock you pass `anthropic.claude-opus-4-7`. On Amazon Bedrock (bedrock-runtime) you pass `global.anthropic.claude-opus-4-7`. If Bedrock is a possible target for your code, make the model ID a per-platform setting.